**When prompt fixes for Claude keep trading off**

Refund rules go into a support prompt, and the quality of Claude's replies to technical questions drops. An improvement for one kind of ticket has harmed a different kind, which suggests that one Messages API request can't cover the whole task. A developer on Claude Platform who runs into this trade-off again and again should try splitting the task into several requests sequenced by code, the design known as a workflow.